An administrator of a third-party (3P) Claude Desktop deployment can take away the "Always allow" choice for connector tools that lack a read-only mark. The restriction covers use outside Code, and it also suspends previously saved approvals for such tools there, apart from in scheduled tasks. It has been available since v19.9903.0 (2026-12-10) and is applied by giving `mcpWriteToolsAlwaysAllowEnabled` the value `false`.